**I've been reading `enforcement_action` on Claude review cases to see what Anthropic did. Isn't that the field to use?**

It's deprecated, so switch to the plural. In a List Review Cases response (`GET /v1/compliance/review/cases`, beta Claude API), the two fields have different shapes:

```json
"enforcement_action": {
  "type": "refusal"
},
"enforcement_actions": [
  {
    "type": "refusal"
  }
]
```

`enforcement_action` is a single object or null. It only ever reports a refusal and is null when none applied. `enforcement_actions` is an array of typed objects, oldest first, and also lists warnings (`warning_letter`) and bans (`organization_banned`), which the old field misses. Anthropic can add actions after sending the case, and an action stays in the array even if Anthropic lifts it.